Updating a CRM, drafting a report and starting a workflow are jobs a team can hand to an AI agent without writing code, provided the agent can read the company's stack and write to it. A shared workspace for building, deploying and managing such agents, independent of any one model and linked to company knowledge, tools and workflows, is what the European software startup Dust offers. Anthropic's case study of this Claude Platform customer describes it as a multiplayer AI platform for human-agent collaboration.